Something odd keeps happening in Dario's museum kiosk, an Electron app that connects visitors to remote guides over Zoom. His code issues an audio command the moment the app opens, and nothing changes.

Timing is a likely cause. The Zoom plugin for Claude, a partner-built plugin in anthropics/knowledge-work-plugins, says in its Electron Meeting SDK lifecycle guidance: "Controller operations before successful auth or join usually fail or no-op." A no-op is a call that has no effect. The meeting controllers cover audio, video, participants, chat and share.

Following the plugin's recommended order, Dario should run `initSDK`, then `authWithJwt`, create or get the meeting service, and call `joinMeeting` or `startMeeting`. After that the app subscribes callbacks and applies controller actions, which is where his audio command belongs.